**The one GPL entry in the PDF skill's license list**

Of the eight PDF libraries and tools whose licenses are listed in Anthropic's PDF skill reference (`skills/pdf/REFERENCE.md` in the anthropics/skills GitHub repository), exactly one carries a GPL license. The other seven are labeled BSD, MIT, Apache or Apache/BSD. The GPL-2 License entry is poppler-utils. By contrast, the Apache License is what the same list shows for the qpdf command-line tool.